**Falling back to Sonnet 5, then Haiku 5.5**

To have Claude Code try Sonnet 5 first and Haiku 5.5 second when the primary model fails, list their IDs in that order under `fallbackModel` in any settings file. Aliases work as entries too, and `"default"` stands for the default model. The key stays unset until someone adds it. For a different chain in a single session, pass `--fallback-model`, which overrides the setting for that session.

```json
{
  "fallbackModel": ["claude-sonnet-5", "claude-haiku-5-5"]
}
```